A revenue analyst, Olga, inherited a long query of nested steps that nobody on her team can follow, and she wants its replacement to be easier to read. The `/write-query` skill in Anthropic's Data Analyst plugin sets three structure rules for the SQL that Claude writes. When a query has multiple logical steps, it uses CTEs, which are WITH clauses, for readability. Each CTE holds one logical transformation or one data source. Each CTE also gets a descriptive name, and the skill's examples are `daily_signups`, `active_users` and `revenue_by_product`. If Olga asks for a report that counts signups per day, identifies active users and totals revenue per product, these rules point to a separate named CTE for each of those steps.